**How would I limit a tool argument to two choices, give it a fallback value and explain it? I'm using Zod with Claude's TypeScript tool runner.**

Chain Zod methods on that field inside the `z.object({...})` passed as `inputSchema` to `betaZodTool()`, the Anthropic TypeScript SDK's Zod helper for the beta tool runner. `z.enum([...])` lists the allowed values, `.default(...)` sets the fallback, and `.describe(...)` supplies the description. The helper requires Zod 3.25.0 or higher.

```typescript
import { betaZodTool } from "@anthropic-ai/sdk/helpers/beta/zod";
import { z } from "zod";

const getWeatherTool = betaZodTool({
  name: "get_weather",
  description: "Get the current weather in a given location",
  inputSchema: z.object({
    location: z.string().describe("The city and state, e.g. San Francisco, CA"),
    unit: z.enum(["celsius", "fahrenheit"]).default("fahrenheit").describe("Temperature unit")
  }),
  run: async (input) => JSON.stringify({ temperature: "20°C", condition: "Sunny" })
});
```

Here `unit` accepts `celsius` or `fahrenheit` and defaults to `fahrenheit`.